**Intune deployment of Claude Desktop on 3P**

Intune can deploy the `.msix` package of Claude Desktop on third-party (3P), the Claude Desktop app configured for third-party inference, to Windows devices in two ways. The choice depends on auto-update:

* Auto-update enabled: deploy the package as a Win32 app with Anthropic's install and detection scripts (https://downloads.claude.ai/releases/enterprise/intune/Claude-Intune-README.md), and set the app's **Install behavior** to **System**.
* Auto-update disabled through the `disableAutoUpdates` key: deploy the package as a line-of-business app in device context, assigned to a device group.